**Q: I copied the full User-Agent string from a Claude hosted-browser visit into my filter as an exact match. That should keep catching it, right?**

Not reliably. An Anthropic-hosted browser, which some Claude products such as Claude Duet use for tasks a user directs, sends the browser's own User-Agent header with the `Claude-Agent` token added. For example:

```
Mozilla/5.0 (X11; Linux x86_64) AppleWebKit/537.36 (KHTML, like Gecko; compatible; Claude-Agent/1.0) Chrome/154.0.0.0 Safari/537.36
```

The rest of that string can change, and an exact-match rule stops firing when it does. Rewrite the filter to look for `Claude-Agent` within the header. To conclude that a matching request is genuine, also check its source IP against the Claude-Agent addresses published at https://claude.com/.well-known/sail.